Claude Models on Google Cloud (Anthropic managed) doesn't inherit access or configuration from an existing Anthropic organization that you move away from. API keys, workspaces, and Claude Console settings don't carry over. Instead of creating API keys, grant IAM roles on the Google Cloud project, and recreate your workspaces in the new organization. Stored resources need planning as well: files, skills, batches, and Claude Managed Agents resources remain in the existing organization.